An office-supply assistant fills shopping carts for small businesses. Its developer inspects only the first action of each Claude turn for risk. One turn arrives with three actions, and the third is the click that places the order.

Claude's browser use tool (`browser_toolset_20260801` on the Claude API) can return several member calls in a single turn, which the application runs in order. Reviewing the first call alone lets later ones through. The confirmation check therefore belongs in the executor, the application code that runs the calls, and it should happen before each call.

A human should confirm consequential actions and anything that requires affirmative consent: purchasing, modifying accounts, messaging, and accepting terms. For the supply assistant, that means the executor pauses ahead of the order click, and also ahead of ticking a terms box, until a person approves.